Keeping labeled files and email from being read by Claude starts with the organization choosing the Microsoft Purview sensitivity labels it wants blocked. On a best-effort basis, content bearing a chosen label goes unread in the Microsoft 365 connector. The same is true in Claude for Word, Excel, PowerPoint, and Outlook, provided that members are signed in with an account belonging to that Claude organization. Anthropic's name for this feature is sensitivity label blocking.